"Which one do I send to the cardiologist?" asks a study coordinator, looking at a folder full of markdown and JSON files after a protocol run has finished. He needs the single document that holds the whole draft.

The file he wants is `waypoints/protocol_complete.md`. It is the one new file that Step 5, the concatenation step of the clinical-trial-protocol skill in the anthropics/healthcare GitHub repository, creates. It contains the complete protocol with all 12 sections, from the Statement of Compliance through the References, and it runs to about 5,000-15,000 lines. The other files that Step 5 touches already existed and are either updated or preserved. The skill labels the protocol a draft for planning and discussion purposes only, and it lists clinical expert review among the items required before study initiation.